`stream.stopVideo()` in the Zoom Video SDK for Web ends video capture and turns off the camera. It leaves the attached video element in place, and that element then shows black or a placeholder. The video-rendering guide in the Zoom plugin for Claude follows the awaited stop call with a cleanup step: it reads the current user's ID from `client.getCurrentUserInfo().userId` and passes it to `stream.detachVideo()`.

```javascript
await stream.stopVideo();

const currentUser = client.getCurrentUserInfo();
await stream.detachVideo(currentUser.userId);
```